# Checklist for MCP tunnel operators who supply their own server certificate

Use this list to deploy a corrected domain or ID on a Claude Enterprise MCP tunnel whose server certificate you provided. Installs with a certificate issued by the tunnel's setup component follow a separate procedure, and you should follow only the one that matches your certificate. A research preview tunnel must be on release 3.0.0 or later. Work through the items in order.

1. **Check the certificate against the correct domain.** On Docker Compose, also print the names in each host's certificate from the deployment directory and compare them with that domain:

   ```bash
   sudo openssl x509 -in data/tls.crt -noout -ext subjectAltName
   ```

2. **Renew if a check fails.** Renew the server certificate for the correct domain before you continue. When every check passes, go on to the next item.

3. **Fix added hosts on Docker Compose.** An added host is a host that you added from the first host. Correct `.env` on each one that holds a wrong `TUNNEL_DOMAIN` or `TUNNEL_ID`. A host with a wrong value keeps taking calls and fails them. If the tunnel ID is new, store a connect token on that host too.

4. **Apply the change.** On Kubernetes, apply it in the cluster. On Docker Compose, apply it on every host whose `.env` or token changed, and handle those hosts one at a time.

5. **Test with a tool call.** This test follows the deployment for both certificate types.

The list has no setup run because setup doesn't run when the server certificate is your own.